Log lines from a spreadsheet formula assistant read `[thinking]` followed by nothing at all. The Go service calls Claude Sonnet 5.6, and its developer wants to see why the model picked one lookup formula over another.

The blank lines come from a default. On Fable 5, 5.1 and 5.2, Mythos 5, 5.1 and 5.2, Opus 4.7 and later, and Sonnet 5 and later, thinking display defaults to omitted, so the text of each `ThinkingBlock` (the content block for Claude's internal reasoning) comes back empty. Seeing it is opt-in. In the Anthropic Go SDK, set `Display` on the adaptive thinking configuration:

```go
adaptive := anthropic.ThinkingConfigAdaptiveParam{
    Display: anthropic.ThinkingConfigAdaptiveDisplaySummarized,
}
params := anthropic.MessageNewParams{
    Model:     "claude-sonnet-5-6",
    MaxTokens: 16000,
    Thinking:  anthropic.ThinkingConfigParamUnion{OfAdaptive: &adaptive},
    Messages: []anthropic.MessageParam{
        anthropic.NewUserMessage(anthropic.NewTextBlock(userQuestion)),
    },
}
```

With the summarized display requested, the `Thinking` field of each `anthropic.ThinkingBlock` has text for the log to print.